**Making status line text clickable in Claude Code**

To have a word such as a repository name act as a hyperlink in Claude Code's status line, the bottom bar that displays your script's output, wrap that word on both sides. Before it goes `\e]8;;URL\a`, holding the address to open. After it goes `\e]8;;\a`, which ends the link. Written as one string, the result looks like this:

```text
\e]8;;URL\aTEXT\e]8;;\a
```

These wrappers are called OSC 8 escape codes.